**FAQ for platform architects: deploying Claude's effort parameter**

*Is effort a beta feature anywhere?*
No. Effort, the setting that trades response thoroughness against token efficiency, is stable on the Claude API, Amazon Bedrock, Amazon Bedrock (bedrock-runtime), Claude Platform on AWS, Microsoft Foundry, and Claude Models on Google Cloud in both the Anthropic managed and Google managed forms.

*What is its data retention status?*
It is eligible for zero data retention (ZDR). Restrictions apply to Covered Models.

*Does every effort capability exist on all of those platforms?*
Not necessarily. Claude Fable 5.2, Claude Mythos 5.2 and Claude Opus 5.6 can change level mid-conversation with a per-message `output_config`, which leaves the prompt cache intact, but only on the platforms that support per-message effort.

*Which field carries the level?*
That depends on the product. A Messages API request uses `output_config.effort`. In Managed Agents, `effort` sits on the agent's model object, and a session's model override can also carry it. Leaving it blank triggers a default in each product, and some models have a Managed Agents default that differs from their Messages API default.

*Which model IDs belong on an allowlist for effort?*

| Family | IDs |
| --- | --- |
| Haiku | `claude-haiku-5-5` |
| Sonnet | `claude-sonnet-4-6`, `claude-sonnet-5`, `claude-sonnet-5-5`, `claude-sonnet-5-6` |
| Opus | `claude-opus-4-5-20251101`, `claude-opus-4-6`, `claude-opus-4-7`, `claude-opus-4-8`, `claude-opus-5`, `claude-opus-5-5`, `claude-opus-5-6` |
| Mythos | `claude-mythos-preview`, `claude-mythos-5`, `claude-mythos-5-1`, `claude-mythos-5-2` |
| Fable | `claude-fable-5`, `claude-fable-5-1`, `claude-fable-5-2` |